**I thought `agent_toolset_20260401` was all or nothing. Can single tools in it really be toggled?**

They can. In Claude Managed Agents, the toolset entry accepts a `configs` list, and each item names one built-in tool and sets `enabled` for it. This Python entry for `client.beta.agents.create` switches off both web tools:

```python
{
    "type": "agent_toolset_20260401",
    "default_config": {"enabled": True, "permission_policy": {"type": "auto"}},
    "configs": [
        {"name": "web_fetch", "enabled": False},
        {"name": "web_search", "enabled": False},
    ],
}
```

Flip those two to `True` only when the job as described needs the web; a general-purpose or open-ended agent should leave them off. Once enabled under `limited` networking, they still reach only the hosts in the environment's `allowed_hosts`.